An organization that turns down a directory connector on the Claude platform can also stop its members from requesting that connector again. One `POST` denies all members currently waiting, and adding `block` means the connector is blocked too, which ends members' ability to ask for it.

```
POST /v1/organizations/connector_requests/{directory_connector_id}/deny
```

This beta Connector Requests API operation is named Deny Connector Request.